**Q: Total beginner here. What has to happen before I can read our Claude Activity Feed through the Compliance API, and which key do I make?**

First, enable the Compliance API for your organization. Then create either a Compliance Access Key, which has scoped permissions, or an Admin API key. Both types can retrieve, filter, and paginate the shared Activity Feed at `GET /v1/compliance/activities`, provided the key carries the `read:compliance_activities` scope. A standalone Claude Console organization, one with no parent organization, uses Admin API keys. Organizations on Claude Platform on AWS or Claude Models on Google Cloud (Anthropic managed) don't create these keys and read the feed with their platform's credentials.